Facts usually come first in classroom questioning, the holding follows, and the harder categories arrive later. That is the ordering claimed by `/law-student:cold-call-prep`, which uses it to rank a set of 6-10 predicted questions by the chance of being asked first. The questions are drawn from five recurring patterns that it attributes to professors: Facts, Holding/rule, Reasoning, Application/hypos (hypotheticals) and Policy/theory. Anthropic publishes the skill in the Law Student plugin of the anthropics/claude-for-legal GitHub repository.